Credibility matters more than being right every time, according to guidance Anthropic published for drafting analyst morning notes. The practical consequence it draws is that when a call proves wrong, the author should own the error in the next morning note. This advice closes the Important Notes list of the morning-note skill, part of the earnings-reviewer plugin in the anthropics/financial-services GitHub repository.